**Reading a local session's transcript, oldest first**

Oldest-first is the default order in which the Claude Compliance API returns a local session's transcript. To read what was said in one local session, a caller sends a GET request to the session's path with `/messages` on the end, supplying the session's identifier as `local_session_id`. The Compliance API reference calls this operation "Retrieve local session messages":

```
GET /v1/compliance/apps/sessions/local/{local_session_id}/messages
```